# How to discover and call an MCP tool

These steps follow Model Context Protocol (MCP) version 2026-07-28, where a client talks to a server in JSON-RPC messages. The requests below leave out the `_meta` request metadata for brevity. That metadata covers `io.modelcontextprotocol/protocolVersion`, `io.modelcontextprotocol/clientInfo` and `io.modelcontextprotocol/clientCapabilities`, and every real request MUST include the required `_meta` fields.

**1. Ask the server for its tools.** Send `tools/list`, an operation that supports pagination and caching:

```json
{
  "jsonrpc": "2.0",
  "id": 1,
  "method": "tools/list",
  "params": { "cursor": "optional-cursor-value" }
}
```

**2. Read the result.** The specification's sample result holds `"resultType": "complete"`, a `tools` array, `"nextCursor": "next-page-cursor"`, `"ttlMs": 300000` and `"cacheScope": "public"`. Its one tool entry looks like this:

```json
{
  "name": "get_weather",
  "title": "Weather Information Provider",
  "description": "Get current weather information for a location",
  "inputSchema": {
    "type": "object",
    "properties": {
      "location": {
        "type": "string",
        "description": "City name or zip code"
      }
    },
    "required": ["location"]
  },
  "icons": [
    {
      "src": "https://example.com/weather-icon.png",
      "mimeType": "image/png",
      "sizes": ["48x48"]
    }
  ]
}
```

The `inputSchema` is a JSON Schema for the expected parameters. Here it requires one string, `location`.

**3. Invoke the tool.** Send `tools/call`, with the tool's `name` and its `arguments` inside `params`:

```json
{
  "jsonrpc": "2.0",
  "id": 2,
  "method": "tools/call",
  "params": {
    "name": "get_weather",
    "arguments": { "location": "New York" }
  }
}
```

**4. Handle the output.** A successful call in this example returns a `content` array with one text item:

```json
{
  "jsonrpc": "2.0",
  "id": 2,
  "result": {
    "resultType": "complete",
    "content": [
      {
        "type": "text",
        "text": "Current weather in New York:\nTemperature: 72°F\nConditions: Partly cloudy"
      }
    ],
    "isError": false
  }
}
```